**Comparing legacy and modern MCP tasks on your machine**

To exercise tasks as of MCP revision 2026-07-28 (the modern era) in the MCP Inspector, call the tools `modern_task` and `modern_input_task`, which are served by `test-servers/configs/tasks-modern-http.json`. For the older, legacy-era behavior, the config is `test-servers/configs/tasks-legacy-http.json`. Each one drives a composable test server from the Inspector repository, started at the repo root once built:

```bash
node test-servers/build/server-composable.js --config test-servers/configs/tasks-legacy-http.json
```

The server writes its URL to stderr; connect to that address.